`display_name` lets you choose the label of a custom skill, a `SKILL.md` directory uploaded to a workspace for Claude Managed Agents (beta). Supplying it at creation is optional. The value may run to 255 characters, and it has no uniqueness requirement inside the workspace. Leave the field out and the display name is taken from the `name` field in `SKILL.md`. Java and PHP spell the field `displayName`; C# and Go spell it `DisplayName`.